Maren manages the office of a small architecture practice and has been told that the firm will start using Claude Cowork. She has been piecing together tips from colleagues, but she wants an ordered path from the basics to team use.

The course "Introduction to Claude Cowork" on Claude Academy (academy.claude.com) gives her that order. Its lessons fall into four groups: "Meet Claude Cowork", "Make Claude Cowork yours", "Use Claude wherever you work" and "Sharing and safety in Claude Cowork". A closing section named "Check your understanding" comes after them. Maren can start at "Meet Claude Cowork" for the basics, work through the groups in sequence, and finish at "Check your understanding" to test what she has learned.